**Turning ClickHouse best practices into a system design**

Choosing between ingestion patterns or modeling patterns, laying out a ClickHouse architecture, and converting general best practices into a design for a specific workload are tasks that the ClickHouse Best Practices plugin in Claude's marketplace assigns to one skill. By its own description, that skill must be used in those cases and acts as a complement to the plugin's `clickhouse-best-practices` skill. It is called `clickhouse-architecture-advisor`.